**Our Claude Managed Agents research job follows links to sites we can't predict, so a host allowlist won't work. Is there a mode that opens up only the web tools?**

The alternative to `limited` networking is `unrestricted`, and it is the option for cases where the sites a job reads can't be listed in advance. Its scope is wider than you're asking for: it gives the whole sandbox full egress (outbound network access), and not only `web_search` and `web_fetch`. If you choose it, keep secrets and sensitive files out of the sandbox.

When you configure an environment for someone else, offer `unrestricted` with that warning and let them decide. Where the sites are known, stay on `limited` and put them in `allowed_hosts`, remembering that each listed host is open to the sandbox too.